Suppose an organization lists a search server in server-managed settings and a records server in a managed settings file, and Claude Code users receive only one of the two. That outcome is the default: with more than one admin settings source in use, a single source, chosen by rank, supplies the provided MCP servers. The administrator merges the sources to deliver both servers. This rule applies to the `managedMcpServers` key, available in Claude Code v2.1.259 or later.